**Q: Our managers go through expense reports one at a time in a chat, and it's clumsy to track which one they're on. What does MCP offer for that sort of step-by-step review?**

Build an MCP App. These are interactive HTML interfaces that a Model Context Protocol server returns and the host displays in the chat, and multi-step workflows are one of the uses they suit. For work that means examining items one by one, the app supplies navigation controls, action buttons and state that persists across interactions. The same pattern covers approving expense reports, reviewing code changes and triaging issues. Because MCP Apps is an extension to the core MCP specification, confirm that your managers' client supports it.